**Question Guide: What to Ask Claude Through the Pipe17 Connector**

The Pipe17 connector in the Claude marketplace links Claude to Pipe17, which its listing calls "the connected OMS for brands and 3PLs" (an order management system for brands and third-party logistics providers). The listing proposes four kinds of questions. Each appears below with the situation it suits and the listed tools whose names refer to the same subject.

**An order is not progressing.** Ask why the order is stuck and which exceptions it has. The tool list includes `get-exception`.

**Stock levels are in doubt.** Ask what inventory a SKU (stock keeping unit) has at every location. Related names in the list are `get-inventory` and `get-location`, and for the products themselves, `get-product`, `get-products` and `get-product-variants`.

**The routing setup needs checking.** Ask how the routing rules are set up. The list has `get-order-routing`, and for other parts of an account's configuration it has `get-automation` and `get-integration`.

**A field needs tracing between two systems.** Ask how the field maps between Pipe17 and a connected system. Two listed tools carry schema mapping in their names: `get-schema-mappings` and `get-schema-mapping-context`.

Customers are not the subject of any of the four suggested questions, but the connector covers them too, with `get-customer` and `get-customers` among its tools.

Whatever the question, the answer is bounded by the account used to sign in. The listing states that Claude acts as the user's Pipe17 user and sees only what that user can see.